Two colleagues disagree about whether to turn their coding model's reasoning all the way up. One is benchmarking the best result the model can possibly reach; the other just wants every routine ticket done as well as possible.

Anthropic's guidance on Claude Opus 4.7 supports only the first of them. The top effort level, max, squeezes out additional performance on genuinely hard problems, Anthropic says, but it shows diminishing returns and is more prone to overthinking. The company advises using max deliberately, for tasks like testing the model's maximum ceiling in evals and for uses that are extremely intelligence-sensitive and not cost-sensitive.

The benchmarking colleague is doing the eval case Anthropic names, so max fits. The one working through routine tickets is better served by xhigh, the Claude Code default for Opus 4.7, which Anthropic recommends for most coding and agentic uses.